A product manager at a meal delivery company is drafting the permission list for a page that shows who oversees each call line and lets a director add or remove those people. She expects three separate entries.

She will find one. The granular scopes reference in the Zoom plugin for Claude, part of the `anthropics/knowledge-work-plugins` repository, pairs Zoom API endpoints with OAuth scopes, the permission strings an app requests. For Zoom Contact Center queue supervisors it lists the same scope on all three rows, "Assign queue supervisors", "List queue supervisors" and "Unassign a queue supervisor":

```
contact_center:delete:queue_supervisor:admin
```

This differs from queue agents in the same table, where listing, assigning and unassigning each have their own read, write or delete scope. For supervisors, the Queues table shows no read or write scope, so the delete-action scope is the one listed even for viewing and adding them.